# Timeline of an Agent's Zoom Cobrowse Session

This timeline follows a support agent through the example app in the customer support co-browsing guide of the partner-built Zoom plugin (`anthropics/knowledge-work-plugins`). The app uses the Zoom Cobrowse SDK to show a customer's browser to the agent.

**First, the token request.** The agent portal POSTs JSON to the app's `/cobrowse-token` endpoint. Four values travel in the body: `role: 2`, which means agent; a `userId` such as `"agent_" + Date.now()`; the agent's `userName`; and the `caseId` of the support case.

**Next, the log entry.** After signing the token and before returning it, the endpoint calls an app-side function that records the session in the app's database:

```javascript
function logCobrowseSession(caseId, userId, role) {
  const log = {
    caseId,
    userId,
    role: role === 1 ? 'customer' : 'agent',
    timestamp: new Date(),
    sessionType: 'cobrowse'
  };
  
  database.sessions.insert(log);
}
```

Because the role here is 2, the stored value is `'agent'`.

**Then, the embedded view.** With the token in hand, the portal points its iframe at Zoom's desk template:

```javascript
const iframe = document.getElementById("cobrowse-frame");
iframe.src = `https://us01-zcb.zoom.us/sdkapi/zcb/frame-templates/desk?access_token=${token}`;
```

**During the session.** The guide's session limits apply. All connections must use HTTPS, and no more than 5 agents can take part in one customer session.

**At the end.** Two of the listed limits concern time. Ten minutes of inactivity ends the session automatically, and the token itself expires after 2 hours.